Access to Anthropic's most capable models, zero data retention (ZDR), and automated safety monitoring to help detect sophisticated misuse: eligible customers can get these three things together within a product that another company has built on Claude. The company building the product is the one that offers the arrangement to its customers. Anthropic introduced it in beta on December 17, 2026, as ZDR with Enterprise Frontier Safeguards (EFS).